# Troubleshooting tau2-bench: Symptoms and Causes

These entries come from the τ-bench setup guide in Anthropic's anthropics/cwc-workshops repository. tau2-bench is Sierra's agentic tool-use benchmark, and `tau2` is its CLI.

**The terminal shows nothing for a minute or two.** tau2's stdout is heavily buffered. Even a 1-task smoke test in the foreground prints nothing for 1-2 minutes before the metrics panel appears, and `tail -f` on captured output looks silent for minutes. Silence does not mean the process is hung.

**`results.json` contains only `"simulations": []`.** tau2 creates the file at the start and writes entries only once the entire run has finished. Wait for a backgrounded run to exit before inspecting results:

```bash
until ! pgrep -f "tau2 run" > /dev/null; do sleep 3; done
```

**tau2 cannot import `audioop`.** The interpreter is Python 3.13, which removed `audioop` from the standard library, while tau2's base install imports it unconditionally. Run `pip install audioop-lts` after `pip install -e .`. Python 3.12 avoids the problem and is preferred when available.

**A command hits the system Python although the venv was activated earlier.** In most harnesses, `cd` sticks between separate Bash tool calls but `source .venv/bin/activate` does not. Either activate and chain every command with `&&`, or use the absolute paths of `.venv/bin/pip` and `.venv/bin/tau2`.

**A package installed cleanly but fails to import.** Check whether two kinds of tool were mixed. `uv`, `poetry`, `hatch` and `conda` manage their own environments, whereas `pip` and `conda install` change whichever one is active, so a mix can put the package in the wrong place without any warning. Install, execute and verify through the same path.